**Two pages from Claude, two access rules**

Viktor, a backend developer, published a benchmark page from his own coding session. Last week a page Claude posted in his team's Slack channel opened for everyone in it, so he assumes the same people can see this one.

The two kinds of artifact work differently. A Claude Tag artifact is a web page hosted on claude.ai that a session publishes from a Slack channel. Its access follows that channel: anyone with access to the channel can open it, which in a public channel means everyone in the workspace.

An artifact published from your own Claude Code session belongs to you, and you control who can open it. The sharing options depend on your plan and organization settings. Viktor's benchmark page came from Claude Code, so he decides who can open it, using the sharing options his plan and organization allow.